# Decision Guide: Which Long-Running Needs Did MCP Tasks (SEP-1686) Cover?

SEP-1686, created on 2025-10-20, designed tasks for the Model Context Protocol (MCP). A task wraps a request, such as a tool call, so that its state can be polled and its result fetched later. The design shipped as an experimental feature in the `2025-11-25` specification, and the SEP survives as a historical record; the draft specification relocates tasks to the `io.modelcontextprotocol/tasks` extension (SEP-2663). The proposal graded itself against several needs, and the grades differ.

| Need | Coverage stated in SEP-1686 |
| - | - |
| One shared background pattern for many tools (code migration) | Directly supported |
| Deterministic polling with prompt cleanup (deep research) | Fully supported, apart from notifying the model |
| Agents that keep working while peers are slow | Supported through host background polling |
| Intermediate results from a running test suite | Not fully supported |

**Many tools need the same pattern.** The code migration team wanted tool state polled natively at the data layer, so that a tool could move to the background and leave other work in the chat session unblocked, with polling and result retrieval staying deterministic. The proposal said it supported this common solution directly.

**The result should be collected and removed right away.** Deterministic polling made it possible to retrieve a deep research result immediately and delete it from the server. The host application still had to inform the model.

**Slow agents hold up a multi-agent system.** Where agents talking over MCP suffered cascading delays, hosts could implement background polling for select tool calls, and agents would not be blocked.

**Partial output is needed mid-run.** The test execution case asked for polling driven by the host application that returns intermediate results. SEP-1686 enabled the polling only and described extending the Task execution model for the remainder as future work.